**If a `bash` call sits in my approval queue for ten minutes, will the shell look the same when I finally confirm it? This is Claude Managed Agents with async tools.**

Don't count on it. With async tools (beta), a call that waits on you doesn't halt the agent's other work, so expect the shell's state to change during those ten minutes. The command you approve may run against a shell that differs from the one that existed when the agent asked.

A call needs your review when its `evaluated_permission` is `ask`, and you answer with a `user.tool_confirmation` event. That approval holds one call. Keep this in mind if your client was written for sessions without async tools and assumes the shell stands still while you decide.